**Q: I figured trial participants have to come off their existing treatment so the results stay clean. Is that how Anthropic's clinical-trial-protocol skill writes it?**

Not as a general rule. The clinical-trial-protocol skill in the anthropics/healthcare GitHub repository has protocol Section 6.6, Concomitant Therapy, include a part on required standard of care. That part names the medications that must be continued, specifically standard of care that cannot be withheld for ethical reasons. It also describes background therapy when the study intervention is added on top of standard of care. The skill offers sample wording for such a requirement: "Participants must continue standard of care [specific therapy]". Drugs that are not allowed during the study are listed separately, under prohibited medications.